**Q: What are the OpenTelemetry span names for creating, fetching, updating, deleting and archiving a session through Claude's Sessions API? I guessed update would be a `PATCH`.**

Update is a `POST`. The Anthropic SDK and the Claude API both emit these spans for the session-level endpoints:

| Span | Endpoint |
| --- | --- |
| `anthropic.sessions.create` | `POST /v1/sessions` |
| `anthropic.sessions.list` | `GET /v1/sessions` |
| `anthropic.sessions.retrieve` | `GET /v1/sessions/{session_id}` |
| `anthropic.sessions.update` | `POST /v1/sessions/{session_id}` |
| `anthropic.sessions.delete` | `DELETE /v1/sessions/{session_id}` |
| `anthropic.sessions.archive` | `POST /v1/sessions/{session_id}/archive` |

Retrieve, update and delete share one path and differ by HTTP method, while archive has its own `/archive` path.